Priyanka administers Claude Desktop for an insurance firm's engineering group, a third-party (3P) deployment that reaches Claude through a cloud provider. Her policy requires the Code sandbox, and two developers have asked to try Code Mode, an experimental feature, without her lifting that requirement.

Claude Desktop v19.39161.1, released on 2026-12-17, added a setting for this case on third-party deployments: `codeModeWithSandboxEnabled`. It was off by default. Setting it to `true` let people on cloud providers use Code Mode where the administrator requires the Code sandbox.

Priyanka has one consequence to weigh first: with the setting on, Claude's scripts run outside that sandbox. She also has a second place to check. If Claude Code's managed settings require a sandbox too, she needs to set `sandbox.allowCodeMode` to `true` in those managed settings as well as turning on `codeModeWithSandboxEnabled`.